**I've just started on a project that uses Infobip's APIs, and a colleague told me the Infobip plugin for Claude only covers the API guides. I mostly need setup steps and to see what changed in recent releases. Is it no use to me, then?**

Your colleague's description is too narrow. According to its Claude marketplace listing, the Infobip Documentation plugin lets you find, browse and reference four kinds of material directly from Claude: Infobip product documentation, API guides, setup instructions and release notes. The setup steps and the release changes you need are both on that list. The listing also describes the plugin as "Useful for answering product, technical, and implementation questions fast," so it is presented as covering general product questions along with technical ones.